**An RBAC Role ID that matches nothing in the Claude API**

When a request to the Claude API's Organization endpoints supplies an ID for an RBAC (role-based access control) Role and no role with that ID is found, the response has HTTP status 404. The documented description reads: "No RBAC Role with this ID was found." The error code for this case is `rbac_role_not_found`, and its details object is named `RBACRoleNotFoundErrorDetails`.